Seven Claude SDKs ship the client-side fallback middleware: Python, TypeScript, C#, Go, Java, PHP and Ruby. The middleware is in beta and retries a refused request on the next model in a list set by the developer. Setup follows the same outline in each: add the middleware to the client along with the fallback models, then call the beta Messages method.